From 6 up to 15: that is the range of Claude models that can take an advisory token total for an agentic loop, depending on where the request is sent. Microsoft Foundry (hosted on Azure) sits at the bottom with 6. Claude Platform on AWS follows with 11. Microsoft Foundry (hosted on Anthropic) has 14, as do the Anthropic managed and Google managed offerings of Claude Models on Google Cloud. The Claude API tops the range with 15. These numbers describe the Messages API beta named task budgets.